**Spinning up a second browser toolset. Will it inherit approvals from the first?** *Python SDK, using the `make_confirm()` pattern.*

It won't, provided you call the factory again. In the documented example for Claude's beta browser toolset, the set of approvals is created inside `make_confirm()` (TypeScript: `makeConfirm()`):

```python
def make_confirm() -> Callable[[BetaConfirmContext], bool]:
    granted: set[tuple[str, str, str]] = set()

    def confirm(context: BetaConfirmContext) -> bool:
        ...  # asks a person and records approvals in granted

    return confirm
```

Every call therefore returns a callable with no approvals. Passing one returned callable to two toolsets would share its `granted` set between them, so write `confirm=make_confirm()` once for each toolset you construct. Each user should also have a toolset of their own.